**How widely used is MCP? Numbers, please.**

Anthropic gave figures for the Model Context Protocol (MCP) on April 22, 2026. The MCP SDKs had recently surpassed 300 million downloads a month, up from 100 million at the start of the year, with what Anthropic called strong adoption across enterprises and popular agentic platforms. Its directory held over 200 MCP servers, and millions of people used MCP with Claude every day. Anthropic also said the protocol underpinned much of what it had recently shipped, naming Claude Cowork, Claude Managed Agents, and channels in Claude Code.